**How to reach GitHub under the dedupe command in anthropics/claude-code**

The dedupe command, a file of instructions for Claude in the anthropics/claude-code repository, finds duplicate GitHub issues. It directs Claude, and the agents Claude launches, to reach GitHub with the repository script `./scripts/gh.sh`. Web fetch and raw `gh` are not to be used, and neither are other tools such as other MCP servers or file edits. The one additional tool is the comment script, `./scripts/comment-on-duplicates.sh`. Claude is told to pass these notes on to its agents.

The command supplies four example calls.

To view an issue:

```
./scripts/gh.sh issue view 123
```

To view it along with its comments:

```
./scripts/gh.sh issue view 123 --comments
```

To list issues:

```
./scripts/gh.sh issue list --state open --limit 20
```

To search for issues:

```
./scripts/gh.sh search issues "query" --limit 10
```

Viewing and searching correspond to the middle of the command's workflow. Once an initial check has found the issue eligible, one agent views the issue and returns a summary. Claude then starts 5 parallel agents that search GitHub for duplicates, and the command asks for diverse keywords and search approaches in those searches.

The two-script limit also appears in the frontmatter, the settings block at the top of the file, where the allowed Bash tools are the GitHub script and the duplicate-comment script:

```
allowed-tools: Bash(./scripts/gh.sh:*), Bash(./scripts/comment-on-duplicates.sh:*)
```